**Delete Service Account Workspace Member (Claude Platform Organization API)**

Delete Service Account Workspace Member is the Claude Platform Organization API endpoint that removes a service account's membership in a workspace. Its path carries two identifiers, the workspace first and the service account second:

```
DELETE /v1/organizations/workspaces/{workspace_id}/service_accounts/{service_account_id}
```

The endpoint requires an OAuth access token with the `org:admin` scope. That token comes either from running `ant auth login --scope org:admin` or from a workload identity federation (WIF) rule. Admin API keys are not accepted for this call.